A lab engineer lets the model run attack chains autonomously on a test machine. To keep traffic from wandering, she wrote firewall rules on that same machine and kept no record of connections. Her lab holds Red Team Access in Anthropic's Cyber Verification Program.

The network egress requirement, which Red Team Access and Specialized Access share, asks for more. Wherever the model performs offensive or agentic work, outbound traffic must be limited to an allow-list that is enforced off the host, and the traffic must be logged. She has to move enforcement off the test machine and turn on logging.

One exception exists. A workstation used only for interactive prompting may use an on-host allow-list, provided the agentic work itself runs in a sandbox that cannot change that list.